Per-request visibility into Claude API traffic is available to Java applications in the form of spans, one emitted for every request that the Anthropic Java SDK sends. An operations team can forward them to the observability platform it uses. The condition for getting them sits on the application side: it must register a tracer provider for OpenTelemetry, the tracing system that the SDK supports.